**My HTTP client retries every `5xx` automatically. Fine to leave that on for plugin uploads?**

Turn it off for those calls. In a Claude Enterprise Plugins API release pipeline, an upload that returns a `5xx`, or whose response is lost, should not be resent right away. Follow the API's failed-upload procedure first, and only then send the request again. This applies to both upload calls:

```http
POST /v1/organizations/plugins
POST /v1/organizations/plugins/{plugin_id}/versions
```

The first creates the plugin from your initial build, and the second adds each new build as a version. For every new build, the order is fixed: record the plugin's `latest_version_id`, then upload the version. Both calls need the `write:plugins` scope on an Enterprise Admin API key.